The ownership file says one team handles declined card payments, yet a technical program manager notices a different team answering every time declines spike. Who should be notified? The fictional run1-webshop example in anthropics/oncall-kit hit exactly this conflict. Its `ONCALL.md` has a routing tree that maps each failure class to an owner, and conflicts were resolved in the Interview phase of setup with the rule that who-actually-responds won.

For `card-declines`, CODEOWNERS named `@payments-core`, but threads showed `@risk-eng` responding, so `@risk-eng` became the owner, resolved 2026-06-02. In the same tree, `webhook-lag` and `checkout-latency` go to `@payments-core`, CDN-config causes of latency route to `@web-platform`, and anything company-blocking escalates immediately to `@eng-escalation`.